**Anthropic's sample ticket routing prompt seems to state the output format twice. Copy-paste mistake?**

The example does state it twice, and both statements agree. Early on, the prompt tells Claude to write a one-sentence summary of the request inside `<summary>` tags first and then give the classification label inside an `<intent>` tag. After the sample tickets, it closes with a reminder:

```text
Remember to always include your one-sentence summary before your intent output. The summary should be enclosed in <summary> tags and the intent in <intent> tags. Return only the summary and the intent.
```

That closing passage restates the order (summary, then intent) and the tag names. It also adds an instruction that the earlier passage lacks: "Return only the summary and the intent."